Two bucket records refuse to go away at a snow-plow dispatch company, and the engineer can't tell why. One served a workspace last winter and was later unlinked; the other never served any.

Each is an External Storage, Anthropic's record of a Google Cloud Storage bucket for customer-owned storage in Enterprise Frontier Safeguards (beta) on Claude Platform. A failed Admin API delete states its reason in `error.details.error_code`.

The first returns `external_storage_in_use`, meaning a workspace has used the bucket. Unlinking didn't help, because the status stays `active` or `draining` even after the last detach. The engineer has to contact the Anthropic account team.

The second returns `external_storage_in_workspace_policy`: the organization's policy lists that bucket. Here the engineer removes the bucket from the policy in the Claude Console, then sends the delete again.